`computer_20251124` is the earlier version of the computer use tool on Claude Platform. Claude Fable 5.2 returns a 400 error for it on every platform except Amazon Bedrock, so a request to `claude-fable-5-2` on the Claude API fails if it declares this tool. The error is one of the breaking changes from Claude Fable 5.1. Outside Amazon Bedrock, the replacement to declare is `computer_toolset_20260801`.